`cost-regression-check` is a skill in the AWS Startups Solution Architecture plugin, which is listed in the Claude marketplace. It is intended for a company that pays its AWS bill from a fixed monthly ceiling, often funded by credits. The changes it concerns are pull requests and other infrastructure-as-code changes, meaning edits to infrastructure defined in files, with Terraform named as one example.